An Owner (Owner or Primary Owner) is the person who revokes the first install's certificate authority (CA) during a certificate option change on a Claude Enterprise MCP tunnel. The revocation is part of removing the first install, whether that removal happens early or after the second install passes its tool call test. It takes place only if nothing else uses the CA, since revoking a CA in use makes requests fail.